**Q: I'm new to Anthropic's healthcare plugin and found a file called `state-policy/CRAWL.md` inside the fraud-detection skill. What is it for?**

That file, in the GitHub repository anthropics/healthcare, holds loop instructions for a crawl of state Medicaid policy documents. It is called from `/loop`, self-paced, and each pass of the loop is called a tick. One tick handles exactly one state and does four things: it discovers that state's Medicaid provider-policy index page, scrapes the links to policy PDFs from that page in Chrome, writes a config file named `<state>.json`, and flips the state's row in the checklist, `STATES.md`. The crawl collects links and configs only. Downloading the PDFs is left to a separate script, `fetch-reference.js`, once the configs exist.